Placed on the line above a function definition, `@beta_tool` turns the function into a tool for the Anthropic Python SDK's beta tool runner, which runs it when Claude calls it. The decorator derives the tool's JSON schema by inspecting the arguments and the docstring. In this minimal example, the docstring holds a description and an `Args:` section, and the sum is passed through `str()` because numbers must be encoded as strings before being returned.

```python
from anthropic import beta_tool


@beta_tool
def calculate_sum(a: int, b: int) -> str:
    """Add two numbers together.

    Args:
        a: First number
        b: Second number
    """
    return str(a + b)
```